Lars maintains a pipeline that runs Claude Code without anyone at the keyboard. Fresh checkouts need one kind of preparation before Claude starts, and his weekly upkeep run needs another. So far he has chained separate scripts in front of each call.

Claude Code's Setup hooks can carry this work, and two CLI flags choose which ones run before the session. `--init` runs the Setup hooks that have the `init` matcher, while `--maintenance` runs those with the `maintenance` matcher:

```bash
claude -p --init "query"
claude -p --maintenance "query"
```

Both flags work only in print mode, the `-p` form that answers a query and then exits. Lars attaches his first-time steps to the `init` matcher and his upkeep steps to `maintenance`, then picks the matching flag for each job.